Apps that cannot be taken down or shut off, in contrast to those on a normal cloud account, are what one Claude marketplace listing promises its users. The same listing adds that the apps are built for immunity to infrastructure hacks and to traditional cyber attacks. These claims come from Caffeine, the AI app builder that deploys each app onto the Internet Computer (ICP).